**Automatic Skill matching in the Messages API**

Automatic Skill matching is the step in which Claude connects a user's task to the relevant Agent Skill listed in a Messages API request. In a request to `claude-opus-5-6` that lists the `pptx` Skill, enables code execution and asks for a presentation, Claude determines that the PowerPoint Skill applies and loads its full instructions. Loading those instructions is the second level of progressive disclosure; at the first level Claude has only each Skill's name and description. Claude then runs the Skill's code to create the presentation.